**Look before you click: four early decisions in Amazon Bedrock ZDR setup**

Offering zero data retention (ZDR) to end customers on Amazon Bedrock involves actions with wide or lasting effects. Each one below has a decision to settle beforehand.

**Before you link: which organization?** You can't unlink an AWS account yourself. Choose the organization on the Claude API where your user profiles are kept. When the profiles are on Claude Platform on AWS, ask your Anthropic account team how to get ZDR. A company that reaches Claude only through Amazon Bedrock might have no Anthropic organization at all. Its admin creates a free account in the Verification Portal ahead of the access request and selects **Company or organization**. User profiles are created in that organization later.

**Before you accept the terms: does the organization have Legacy ZDR?** The acceptance can reach beyond Bedrock. For an organization with Legacy ZDR that also serves end customers on Claude Platform, it switches ZDR on in all workspaces there that don't have 30-day retention. Separate that traffic before the admin accepts.

**Before you pick an AWS account: is it used for Enterprise Frontier Safeguards?** An account that already serves end customers with Enterprise Frontier Safeguards is the wrong one for ZDR, so select another. For any account or project set up for Enterprise Frontier Safeguards, ask the account team before you change its retention mode.

**Before you opt in: what still runs in the account?** After the opt-in, ZDR covers all that the account sends to the models in AWS's program. Route your own company's usage and end customers who aren't eligible through another account, and don't opt that account in. The opt-in waits until the last of that traffic has left.